Hooks, `deny` rules and `ask` rules in a repository's `.claude/settings.json` take effect in a Claude Code cloud session because the file is part of the cloned repo. One condition applies: the session must have started with one repository, with none added since. They don't apply in Claude Tag sessions, nor in the sessions that load less repository configuration, which are cloud threads in a project, PR Steward sessions and Approvals classifier runs. `allow` rules are treated differently and aren't available in an Anthropic-hosted environment.